Hoping to keep Claude inside the right folder, a developer of a 3D-printing queue manager plans to add a `folder` argument alongside each shell command Claude asks for, and sketches a JSON description of the inputs to send with the request.

That description has no place in the request. Claude Platform's bash tool is schema-less: the developer supplies no `input_schema`, the field that would otherwise spell out a tool's inputs. The schema is already built into Claude's model, and it cannot be altered. The complete definition is:

```json
{"type": "bash_20250124", "name": "bash"}
```

Claude fills in only the built-in fields, `command` and `restart`. Since the queue manager owns the persistent bash session where commands run, its working directory carries from one command to the next without an extra argument.